Not writing the agent loop or tool execution still leaves a developer building with Claude one question to answer: operate the process yourself, or have Anthropic host it? Two build paths remove that writing work, and each gives a different answer. If the developer operates the process, the path is the Claude Agent SDK. If Anthropic does the hosting, runtime included, the path is Claude Managed Agents, which offloads more of the implementation.